HTTP 200 with empty content, or with an answer that stops partway, is what a caller sees when a Claude safety classifier (a check on requests and responses) declines a request. Since nothing failed at the HTTP level, a monitor that tracks only the share of failed calls never registers the event. This kind of response is a refusal, marked by `stop_reason` set to `refusal`, and the best practice is to count it separately from errors.